**Reference card: `ant beta:worker`**

The `ant` CLI includes a worker for Claude Managed Agents environments created with `config.type: "self_hosted"`. It polls Anthropic for work and executes the agent's tool calls on your machine.

Minimal start, using the environment key generated in the Console:

```sh
export ANTHROPIC_ENVIRONMENT_KEY=sk-ant-oat01-...
ant beta:worker poll --environment-id env_... --workdir /workspace
```

| Flag on `poll` | Effect |
|---|---|
| `--environment-id` | Falls back to `ANTHROPIC_ENVIRONMENT_ID` |
| `--environment-key` | Overrides `ANTHROPIC_ENVIRONMENT_KEY` |
| `--workdir` | Directory the tools operate in and are sandboxed to; default `.` |
| `--on-work <script>` | Runs your script per work item |
| `--max-idle` | Default `60s` |
| `--unrestricted-paths`, `--log-format` | Described in `ant beta:worker poll --help` |

**Default directory.** Omitting `--workdir` points the agent's tools at the directory where the command was launched.

**Tools.** The set is `bash`, `read`, `write`, `edit`, `glob` and `grep`, and it cannot be extended. Custom tools call for the SDK worker.

**Stopping.** Send SIGTERM or SIGINT. The process drains the work already in flight and exits cleanly.

**Per-session containers.** A typical `--on-work` script launches a new container for every session. Its entrypoint uses the `run` subcommand instead of `poll`:

```sh
ant beta:worker run --workdir <dir>
```

When the session needs memory stores, use the SDK worker as the entrypoint instead, since the CLI worker does not mount them.